**Understanding legacy code: what Anthropic's Code Modernization Playbook expects of an agentic tool**

Anthropic's Code Modernization Playbook includes guidance on how an organization should pick an agentic coding solution for modernizing legacy code. It names five capabilities to assess: deep codebase awareness, working with all existing tools, flexible deployment, security by design, and advanced features. In the playbook's account, these capabilities determine whether a tool can cope with the complexity of real-world legacy systems.

Deep codebase awareness is the first capability listed. The playbook says an effective tool understands and navigates a complex codebase without extensive manual setup. Such a tool should run tasks that span multiple files and should automatically understand the project's structure, its dependencies and its architectural patterns. That understanding is what allows consistent changes across an entire codebase.

Claude Code is the playbook's example of an advanced tool in this area. Tools like it, the playbook says, can trace execution paths through multiple files and frameworks. They understand how a change propagates through a system, and they can identify potential impacts before those impacts become problems.

The last capability, advanced features, concerns the technical parts of the solution. The playbook holds that effective agentic coding solutions have three essential components:

1. Memory systems, which maintain context across long-running projects.
2. Function capabilities, which execute complex transformations.
3. The ability to connect to many tools through open standards such as the Model Context Protocol (MCP).

According to the playbook, the three components work together to ensure successful modernization outcomes.